**I have time to try one cost cut on my Claude Opus 5.5 coding agent this sprint: turn effort down or add cheap subagents. How do they stack up?**

Turning effort down saved roughly twice as much and lost more passes. In Anthropic's 134-task coding measurement on Claude Managed Agents, the baseline was Claude Opus 5.5 alone at `medium`. Running it alone at `low` cost 62% less and passed 9.1 percentage points fewer attempts. Adding Claude Haiku 5.5 subagents at `medium` cost 30% less with 3.3 points fewer when no prompt was added, and 32% less with 4.2 points fewer with a delegation prompt. The `low` comparison was added after the runs. Every difference is paired by task within each run, and Anthropic reports 95% bootstrap intervals over the 134 tasks.